**Stopping provider review requests in both Claude Desktop tabs**

To keep Claude Desktop sessions on an LLM gateway from asking the model provider to review Claude's actions after Claude Code's built-in safety check ends (February 16, 2027), the two tabs need different amounts of work. For Code sessions, removing Auto mode is enough, and it applies when each user has quit and reopened the app. The Claude tab additionally needs **Server-side Auto mode checks** turned off. Auto mode disappears from both tabs when you turn off **Allow Auto mode**, which means setting `autoModeEnabled` to `false`.